Fatima's analytics agent needs a database server during the first part of a session, but once it starts writing the report she wants those tools out of its reach. Today she ends the session and starts another with a different configuration. The Claude Agent SDK for Python makes that unnecessary: `ClaudeSDKClient.toggle_mcp_server(server_name, enabled)` switches an MCP server (a server that supplies tools to the agent) on or off in the middle of a session.

```python
from claude_agent_sdk import ClaudeSDKClient


async def set_database_access(client: ClaudeSDKClient, on: bool):
    await client.toggle_mcp_server("warehouse", on)
```

When the server being disabled is a stdio, SSE, or HTTP server, its tools are removed and the choice is also saved for the project. Because the setting is stored rather than temporary, Fatima passes `True` when she wants the server back.